**Last month we cleared the budget on a Claude Managed Agents deployment. Now we want it back. Do we have to build a new deployment?**

No. In the Managed Agents beta, a deployment's `budget` can be added again after it was cleared, and it can be added to a deployment that never had one. A session's own budget is stricter: it is create-only, so it can be changed or removed but never added afterwards. The deployment's budget is copied onto every session that the deployment fires, which makes it a cap for each session. With this value, a fired session gets a $5 limit, since `amount` is in cents:

```json
"budget": {
  "type": "limit",
  "max_list_cost": { "amount": "500", "currency": "USD" }
}
```